When a Claude Code session is missing from retrieved transcripts, how it authenticated and where it ran can explain the gap. Signing in with a Claude Console Developer API key excludes it. Running through Amazon Bedrock, Google Cloud, or Microsoft Foundry excludes it too. Running as a Claude Code cloud session, including a cloud scheduled task (once called a routine), excludes it unless that session belongs to a project in the new projects experience, whose coverage is in beta. These are known coverage boundaries of the Compliance API.